**Q: I turned on server-side fallbacks for `claude-fable-5-2` and still got `stop_reason: "refusal"`. Did the fallback not fire?**

A refusal on the final response means that every model in the chain declined: the one you requested and the fallback models after it. Server-side fallbacks are a beta Claude API feature in which a request declined on policy grounds is re-run on another model within the same call, but that other model can refuse too. In the Python SDK, inspect `stop_details` to see why:

```python
response = client.beta.messages.create(
    model="claude-fable-5-2",
    max_tokens=16000,
    betas=["server-side-fallback-2026-07-01"],
    fallbacks=[{"model": "claude-opus-4-8"}],
    messages=[{"role": "user", "content": "..."}],
)

if response.stop_reason == "refusal" and response.stop_details:
    print(response.stop_details.category)
    print(response.stop_details.explanation)
```

If that branch runs in this example, both `claude-fable-5-2` and `claude-opus-4-8` refused.